Each year, a vendor manager at a regional law firm reviews technology suppliers and notes what each one says about keeping pace with professional rules. This cycle Claude is on the list, and he needs to record what Anthropic has said that it will do going forward.

For lawyers using Claude, Anthropic states three commitments. It will keep publishing how its systems work. It will keep its commercial terms aligned with what professional responsibility guidance requires. It will keep engaging in the public conversation as the law develops.

For system details, the manager can consult Anthropic's Trust Center at trust.anthropic.com and its data retention practices article in the Claude Help Center. These statements come from Anthropic's perspective as of June 2026 and are not legal advice. Whether the firm's configuration meets its obligations remains a question for its own counsel.